Only one model's output passed the senior strategy directors with no revisions, and it was Claude's. The test asked several frontier models to analyze a full week of media performance for a luxury cruise client from start to finish, with tool calls into a geo-intelligence engine. "We were no longer talking about a generative tool. We were talking about a colleague," recalled Amedeo Guffanti of JAKALA, the company that ran it. Anthropic's case study names no version for this test but places Claude Opus 4.6, Claude Sonnet 4.6, and Claude Haiku 4.5 in JAKALA's production agents.